When an Entra app registration used for Claude Desktop bootstrap sign-in keeps its default accepted-token-version, the organization's bootstrap server can object to the issuer or audience of a perfectly valid token. Editing the Manifest so the version is `2` addresses this on the Entra side. The alternative is on the server: allow v1 values, namely `sts.windows.net` and `api://CLIENT_ID`, alongside the v2 ones. In the server's logs, the mismatch shows up as `unexpected "iss"` or `unexpected "aud"`.